**Misspelled keys on Windows and Linux in Claude Desktop on 3P**

`HKLM\SOFTWARE\Policies\Claude` holds machine policy for Claude Desktop on third-party (3P), the app in third-party inference mode, on Windows. Even a misspelled value there counts as machine policy and locks the **Configure Third-Party Inference…** window. Administrators should therefore compare each key's value in `managed-config.txt`, from the exported diagnostic report (**Help → Troubleshooting → Generate Diagnostic Report**), with the value they set. On Linux (beta), a misspelled key is listed in `managed-config.txt` under `Parse errors` as an unrecognized key.